**Creating a cloud scheduled task in Claude Code**

A cloud scheduled task (formerly a routine, currently a research preview) can be created from two entry points. On the web, go to claude.ai/code/routines, give the task a name, write instructions describing what Claude should do in each session, pick a repository and choose a trigger. Inside Claude Code, run the `/schedule` command and describe the job in plain language:

```
/schedule daily dependency audit at 9am
```

The idea is the same either way, so use whichever matches how you work.